Midway through a week of tuning a Claude-powered spreadsheet agent, a developer updates the package that runs his eval. The new version reuses sandboxes between cases. Round five scores differently from round four, and he cannot say whether his prompt edit caused it.

Hill-climbing, the practice of changing an app and rerunning a fixed eval, depends on rounds being comparable. They stop being comparable when the serving platform or harness changes execution semantics mid-run. Environment reuse, batching and defaults are examples of such semantics.

Two habits guard against this. The eval runner and its dependencies stay pinned for the whole loop. Any semantics that the eval depends on are verified from run artifacts instead of assumed. His agent needs one environment per case, so he pins the runner and checks each run's artifacts to confirm that every case received its own.